**One-off effort level in Claude Code**

*How do I change effort for a single Claude Code run without it sticking?*

Pass the `--effort` flag with a level name when you launch Claude Code:

```bash
claude --effort low
```

Effort tells the model how many resources to spend on a task, and the flag sets it for that session only. The `/effort` slash command behaves differently, because a level you set with it carries over into your next session. Max is the exception: Claude Code keeps it session-only unless it is set through the `CLAUDE_CODE_EFFORT_LEVEL` environment variable. For a level that applies to one run and then goes away, use the flag.